A building inspector's software contractor gave Claude a crop-and-magnify tool for scanned floor plans, and she needs Claude's coordinates to match the picture she holds.

The Claude Cookbook's Python zoom-tool loop handles this in one user message. The question comes first. Each image follows, pre-resized by the notebook's `prepare_image` helper into a `view` and preceded by a size label:

```python
label = f"Image {i}" if len(views) > 1 else "The image"
content.append({"type": "text", "text": f"\n{label} is {view.width}x{view.height} pixels:"})
content.append({"type": "image", "source": {"type": "base64",
    "media_type": "image/png", "data": pil_to_base64(view)}})
```

`pil_to_base64` is the notebook's encoding helper. Several images are labeled "Image 0", "Image 1" and so on. A closing text block says: "Pixel coordinates start at (0, 0) in the top-left corner, with x increasing to the right and y increasing downward. Use the zoom tool to examine small details like legends, axis labels, and closely spaced values."